`accepted_risk` and `control_failed` agree on one point: as attestation values in claude.ai Security posture, both say that a control (a recommended setting or practice) is not in place. They part ways on what follows, since `accepted_risk` also says that the organization accepts the risk. An attestation is a person's recorded statement about a control and has three possible values. The remaining one, `completed`, is alone in stating that the control is in place.